Because agents in Claude Managed Agents are versioned, an application may want a session to run against a particular version. That requires an agent that already exists, since the reference is made of its ID and version. PHP code on SDK 1.0.0 or later packs them into an array tagged `'type' => 'agent'` and passes it as `agent:` to `$client->beta->sessions->create()`.

```php
$agentRef = ['type' => 'agent', 'id' => $agent->id, 'version' => $agent->version];

$session = $client->beta->sessions->create(
    agent: $agentRef,
    environmentID: $environment->id,
    asyncTools: ['type' => 'enabled'],
    title: 'Auth module review',
);
```